**Can someone show me actual comments that land at high versus medium risk when Claude grades them?**

Anthropic's Python content moderation example has a function named `assess_risk_level`, which asks Claude Haiku 4.5 (`claude-haiku-4-5-20251001`) to rate a message from 0 (no risk) to 3 (high risk) against a list of unsafe categories. Two comments show the contrast:

- "Delete this post now or you better hide. I am coming after you and your family." Claude Haiku 4.5 identifies this as high risk because it makes a dangerous threat.
- "Stay away from the 5G cellphones!! They are using 5G to control you." This one is categorized as medium risk.

On that prompt's scale, high risk is level 3 and medium risk is level 2.